**Q: My notes say "Opus = $5 in, $25 out". Still true?**

Only for some versions. Claude Opus 4.8 and Claude Opus 5 cost $5 input and $25 output per million tokens (MTok) on the Claude API, which puts Opus 5 at half the cost of Claude Fable 5.1 ($10 / $50). Claude Opus 5.5 lowered the price to $4 / $20 per MTok, with cache reads at $0.20.

The cut didn't shrink the model's limits. Claude Opus 5.5 keeps Opus 5's 1M context, 128K output, tokenizer and feature set, though it does have breaking API changes, such as thinking that can't be disabled. It's now the previous Opus and is still served, aimed at long-running agentic coding and knowledge work.